**Note field on permission prompts in screen reader mode**

The note field on permission prompts was added to Claude Code's screen reader mode in version 2.1.348, released December 15, 2026. It gave the user a place to enter a note when answering a permission prompt. Reaching it took two steps in order: first select one of the prompt's options, and then press Tab. The addition was announced for screen reader mode.